**Gateway task on ECS stops with no gateway logs**

When an ECS task for Claude apps gateway on AWS stops and the gateway has logged nothing at all, check whether the execution role can read the three `gateway-` secrets in AWS Secrets Manager. That role needs the `secretsmanager:GetSecretValue` action on each of their ARNs. If the grant is already in place, the remaining explanation is networking: the private subnets can't reach Secrets Manager or Amazon ECR. In both situations ECS reports the stop as `ResourceInitializationError`.